Session transcripts in Claude Managed Agents, Anthropic's beta harness for autonomous agents, persist until you delete them. A session is a running agent instance inside an environment, and it is a stateful resource whose conversation history, sandbox state and outputs are stored server-side. Control over that data remains with you: the API lets you delete a session at any time. Files that you uploaded are not part of that step and are deleted separately.